**Q: I've shipped plenty of C++ but I'm only now adding camera control and multiple cameras to a Zoom Video SDK app on Linux. Which delegate methods are involved, and what arrives in them?**

Three methods of `IZoomVideoSDKDelegate`, the SDK's event callback interface, apply. For camera control, the Linux API reference in the partner-built Zoom plugin lists `onCameraControlRequestResult`, which passes a user and `bool isApproved`, and `onCameraControlRequestReceived`, which passes the user, a `ZoomVideoSDKCameraControlRequestType` and an `IZoomVideoSDKCameraControlRequestHandler*`. For multi-camera, `onMultiCameraStreamStatusChanged` passes a status, the user and `IZoomVideoSDKRawDataPipe* pVideoPipe`, a pointer to the class described as the video/share raw data pipe.

```cpp
virtual void onCameraControlRequestResult(IZoomVideoSDKUser* pUser, bool isApproved) = 0;
virtual void onCameraControlRequestReceived(IZoomVideoSDKUser* pUser,
                                           ZoomVideoSDKCameraControlRequestType requestType,
                                           IZoomVideoSDKCameraControlRequestHandler* handler) = 0;
virtual void onMultiCameraStreamStatusChanged(ZoomVideoSDKMultiCameraStreamStatus status,
                                             IZoomVideoSDKUser* pUser,
                                             IZoomVideoSDKRawDataPipe* pVideoPipe) = 0;
```